Heavy processing triggered by a Zoom event, such as a meeting, webinar or recording event, should run asynchronously, while the webhook handler itself returns `200` quickly. This is treated as a hard requirement, listed alongside a public HTTPS endpoint, handling `endpoint.url_validation` and verifying request signatures (and/or following Zoom verification guidance). The rule is set out by the Zoom plugin for Claude, a partner-built plugin in Anthropic's knowledge-work-plugins GitHub repository, in its guide on using Server-to-Server OAuth with webhooks.